**Why an MCP form schema has to be flat**

A developer at a florist's shop wants her ordering server to ask customers for a delivery address. She pastes in an existing JSON Schema where `address` is an object holding `street` and `city`.

That shape isn't allowed in a form-mode elicitation, the `elicitation/create` request with which a Model Context Protocol (MCP) server asks the user for non-sensitive information through a client form. Under specification 2026-07-28, `requestedSchema` is a restricted subset of JSON Schema. It has `type: "object"`, a `properties` map whose values are `PrimitiveSchemaDefinition` entries (string, number, boolean or enum schemas), an optional `required` array of strings and an optional `$schema` string. Only top-level properties are permitted, with no nesting. She lifts the inner fields to the top:

```json
{
  "type": "object",
  "properties": {
    "street": { "type": "string" },
    "city": { "type": "string" }
  },
  "required": ["street", "city"]
}
```